An engineering lead named Farah is adding an open-source charting library and a new mapping supplier to a tool for her existing customers in the same markets. She wants to know which legal questions that raises.

Categories 4 to 6 of the default framework in the launch-review skill, from the product-legal plugin of Anthropic's claude-for-legal repository, bear on her case. Category 4, IP, covers third-party code or content, open-source license checks and outputs that could infringe, and is skipped only if there are no new dependencies and no user-generated content. Category 5, third-party, asks about a new vendor, partner or integration, and is skipped if there are no new external parties. Category 6, regulatory, asks whether a regulated sector, audience or jurisdiction is touched, and is skipped if users, sectors and jurisdictions match the existing product. Farah's library keeps category 4 in play, and her supplier keeps category 5.